Every week Marcus, a freelance web designer, pastes pictures of his layouts into a chat and asks for feedback on spacing. A picture shows how a page looks, but he wishes the assistant could work with the structure and style rules underneath it.

Wonder, a design plugin in the Claude marketplace, takes a different approach. According to Wonder's listing, the product is built on real HTML and CSS, and for that reason Claude works with "the actual design structure and styling instead of screenshots." HTML describes how a design is structured, and CSS describes how it is styled, so both are present on the Wonder canvas as code. Marcus would keep his layouts on that canvas, which Claude can read and write to. The plugin's tool list includes `get_element_tree` and `get_element_code` among its element tools.